**"Unable to Move Resource State" when switching workspace types**

*I figured a `moved` block handles any refactor, so I used one to turn my `anthropic_workspace` into an `anthropic_beta_workspace`. The plan dies with `Unable to Move Resource State`. What did I get wrong?*

A `moved` block changes a resource's address, but with the Anthropic Terraform provider it can't change the resource's type. Going from `anthropic_workspace` to `anthropic_beta_workspace` is a type change, so the plan stops with the error you saw.

Drop the `moved` block for this job. The conversion has its own procedure, listed on the Terraform Registry reference page for `anthropic_beta_workspace`: https://registry.terraform.io/providers/anthropics/anthropic/latest/docs/resources/beta_workspace. Follow those steps for the workspace, and keep `moved` blocks for cases where the type stays the same and only the address is different.